One volunteer maintains two chat features for a food bank: a Ruby shift-signup assistant and a PHP donation FAQ. Each stores messages in an array and posts all of them to Claude with every reply, and she wants one approach for both.

Message threads (beta, on the Messages API) store the conversation on the server briefly, and the SDK helper sends only new messages after the first turn. It ships in Ruby 2.2.0 and PHP 1.2.0 or later. Creation looks alike in the two languages, but the sending method has a different name.

Ruby uses `send_message`:

```ruby
thread = client.beta.messages.thread(...)
thread.send_message({...})
```

PHP uses `send`:

```php
$thread = $client->beta->messages->thread(...);
$thread->send([...]);
```

Behavior is the same in both, including the beta header being added automatically. The helper holds the conversation only in memory, so a chat that must outlive the process still needs the application's own copy.